**Seeing what a tool does on a stdio MCP server**

Developers who want to watch a Python tool's activity on a local stdio MCP server need an output other than standard output, which carries only MCP messages to the app (Claude Code, for example) and hides most `print()` text. Standard error fits, because it is separate and apps can show it as the server's log. Lines reach it immediately through a logger created like this:

```python
import logging

logger = logging.getLogger(__name__)
```

A call such as `logger.info("Searching rooms")` inside a tool then records a message using Python's `logging` module.